**Listing events of type `session.error`**

The event type `session.error` is what a self-hosted Claude Managed Agents server uses to report outputs that it couldn't store. Check for it after waiting for outputs to sync and before downloading through the preview Files API. List the session's events with that type and two betas, as in this Python example:

```python
betas = ["managed-agents-2026-04-01", "self-hosted-files-2026-12-09"]
events = client.beta.sessions.events.list(
    session_id, types=["session.error"], betas=betas
)
```